**Q: I can't find the spec for an MCP extension under `specification/beta/` or `specification/stable/` any more. It was promoted to core. Where did it go?**

Look in `specification/archived/`. Official Model Context Protocol extensions live in repositories with the `ext-` prefix, where the directory holding a specification shows its stage: `specification/experimental/`, `specification/beta/` or `specification/stable/`. When a Standards Track SEP (a formal spec proposal) promotes an extension into the core specification in some protocol revision R, the extension's specification moves to `specification/archived/`. The move happens once R is released.

Archived doesn't mean irrelevant. For protocol revisions earlier than R, the extension's final revision still applies, and clients supporting those revisions should keep advertising it. For requests declaring R or later, the feature is core behavior.